From hours to minutes per agreement is how Anthropic describes the reduction in redlining time that its legal team has achieved. Part of the approach is tailoring review to particular kinds of documents: the team writes skills for types like third-party vendor agreements and non-disclosure agreements (NDAs). The reported reduction applies to the legal team's Claude-powered contract redlining workflow.